Navigation or a major re-render makes an element reference stale in the Claude Messages API browser toolset, and a reference is also scoped to the tab it came from. These references, strings such as "ref_7", originate in the output of a prior `read_page` or `find` call. The type that carries one as the target of a later action is `BrowserRefTarget`, which holds the string in its `ref` field.

```json
{ "target": { "type": "ref", "ref": "ref_7" } }
```